How far should a federation rule reach inside a Claude API organization? Start from a specific workspace, and widen the rule only when it truly has to cover all of them. A research team's deploy workflow, for instance, acts in the research workspace, so its Workload Identity Federation rule names that workspace through `workspace_id`. The alternative setting, `applies_to_all_workspaces`, fits the exception in which every workspace in the organization needs the rule.